Halfway through a long planning thread about a product launch, a marketing lead named Jonas learns that the admin connected the team's Google Drive to Claude Tag an hour ago. He wants Claude to pull the launch brief from Drive, but he doesn't want to abandon the thread, which holds a week of discussion.

Jonas can stay where he is. For a thread that existed already, the way to use a Claude Tag Google connector is to ask Claude to use the service by name:

```text
@Claude use Google Drive to read the launch brief and list the open decisions.
```

The same approach applies to Google Calendar and Gmail. Only new threads pick up the connector on their own, so naming the service is the step for older ones. The thread must be in a channel where the connector is on, and the brief must be visible to the connected Google account.